**Q: How do you tell if AI PR review is working?**

Anthropic's AI-native SDLC playbook suggests two leading indicators and one lagging indicator for Claude in the pull request review loop. The first leading indicator is time to first review, which the playbook says should fall to minutes. The second is the share of review comments that get resolved without a human touching the branch, using data stored directly on Git. The lagging indicator sets the defects and vulnerabilities caught before merge against those that escape to production, and that comparison is drawn from the PR history and the incident tracker.